**Questions and answers for Claude Corps Cohort 2 host applicants**

These answers draw on the webinar "Claude Corps Cohort 2: How to Become a Host Organization", which is addressed to organizations that applied to host Claude Corps fellows.

**When would a fellow begin at a host organization?**
The webinar places the fellow's start in late February 2027. Its Cohort 2 timeline opens with intake in October and runs through to Basecamp and that start.

**What was the window for the intake interview?**
The interview, revised for Cohort 2, had a planned opening date of October 12 and a due date of October 23. Preparation, the content of the interview, and the question of who should complete it are all treated in the webinar.

**With whom does a host organization sign?**
Agreements are signed with CodePath and Social Finance. Under the heading of contracts and grants, the webinar goes over which documents a host signs with them and when it signs.

**Did the two live sessions differ?**
No. The same content was planned for both sessions of the live webinar.

**What did registering provide?**
Everyone who registered was to get the recording.

**Could attendees ask their own questions?**
Yes. The live webinar had an open Q&A, and attendees were invited to bring questions on four subjects: hosting, intake, matching and contracts.